The MCP Inspector is a browser-based debugging tool built into the Python SDK for MCP (Model Context Protocol). It lets a developer test and debug an MCP server in real time. The server does not have to be connected to a full application first, so its functionality can be exercised directly from a browser while the code is still being written.